Clearing a Claude-made widget from an iPhone or iPad Home Screen is different from deleting it: the widget still exists afterward, and any scheduled task feeding it may keep running. If taking it off the screen is all you want, touch and hold it, choose "Remove Widget," and confirm with "Remove." These custom widgets are part of a Claude for iOS beta on Pro, Max, and Ultra plans.